**Worked example: "Price 250 of PN-4402-A"**

An estimator types this request into a conversation with Claude, running the quote-build skill from the Claude for Manufacturing plugin. No intake form exists, and standard cost is the only material price on hand.

**Intake.** The skill treats the sentence as a minimal intake. Part and quantity are stated by the user; everything else is null and listed on the missing register. Claude is instructed to go ahead, since a buildup with a labelled weaker basis is what the estimator asked for.

**Frame.** The buildup has seven lines: material, labor, machine and burden, setup, outside processing, tooling and margin.

**Material.** The first choice would be an actual purchase price with PO number and date, the only basis reflecting what the plant really pays. The second would be a current supplier quote with its validity period. Neither is available, so the line is labelled "standard cost (3rd preference, no actual-cost comparable)", with a reminder that standard cost does not reveal whether the last such job made money.

**Labor.** Each operation takes setup hours plus run hours at 250 pieces, times the labor rate. Its hours come from one rung of `hours-ladder.md`, chosen per operation: a cited current-revision routing, else recorded closed-job actuals, else the confirmed geometry estimate, else first principles with a note on what would firm them up. Rung, path and cutting-data basis appear on the internal sheet.

**Setup.** The one-time cost of preparing the machine is amortized across the quantity and shown twice, as a total and per unit at each quantity. The skill considers it the most important line in a make-to-order quote, because it is why unit price falls sharply with volume and why quantity breaks exist.